**My browser driver class is written. How do I get Claude to use it without coding the loop myself?**

Put the instance in `tools` on the SDK's tool runner, which runs the agentic loop for you: `client.beta.messages.tool_runner` in Python, `client.beta.messages.toolRunner` in TypeScript. The browser toolset is in beta in both SDKs. In Python, a `with` block wraps the run:

```python
with MyBrowser(backend, url_policy=url_policy) as browser:
    runner = client.beta.messages.tool_runner(
        model="claude-opus-5-6",
        max_tokens=1024,
        tools=[browser],
        messages=[{"role": "user", "content": "Open example.com"}],
        stream=True,
    )
    for stream in runner:
        print(stream.get_final_message())
```

`MyBrowser` is your `BetaAbstractBrowserToolset20260801` subclass, `backend` your browser wrapper, and `url_policy` your URL check. In TypeScript, pass `tools: [browser]` inside a `try` block and call `await browser.close()` in `finally`.